Prompt injection, tool poisoning, and data leakage are runtime threats covered in Anthropic and Google Cloud's technical session on securing Claude agents in production, titled "Claude on Google Cloud: Monitoring and Securing Agents at Scale". The protection that the webinar names for these three threats, describing it as designed to detect them and block them at runtime, is Model Armor.